To find out how much a longer prompt cache lifetime could be worth for a Claude API application, test every available duration against the traffic the application really receives. Take the ordered request timestamps, score a hit for each gap that fits within the time to live (TTL), and repeat with each TTL the platform provides. How far the durations differ is the upper bound on the longer-TTL lever. The repeated procedure is the TTL walk simulation.